Why does a role that only sends messages to Claude need permissions from a different AWS service? On Claude Platform on AWS, the gateway has to hand Anthropic a JWT, and it requests that token from AWS STS while acting as the principal that made the API call. The principal's own permissions therefore decide whether the token is issued. Choosing an API key over SigV4, or the reverse, doesn't remove the dependency. Each caller must be allowed both `sts:TagGetWebIdentityToken` and `sts:GetWebIdentityToken`.